**How should I tear down Zoom Contact Center services on Android when I'm done with them?**

The cleanup pattern in the Zoom plugin's Android Contact Center examples (anthropics/knowledge-work-plugins) does it in `onDestroy()`. It calls `ZoomCCInterface.releaseZoomCCService(...)` once for every identifier that was given to a service at `init`, and only afterwards calls `super.onDestroy()`:

```kotlin
override fun onDestroy() {
    ZoomCCInterface.releaseZoomCCService(chatEntryId)
    ZoomCCInterface.releaseZoomCCService(videoEntryId)
    ZoomCCInterface.releaseZoomCCService(callbackApiKey)
    super.onDestroy()
}
```

The argument is the identifier and not the service object. `chatEntryId` and `videoEntryId` are the `entryId` values used to initialize chat and video, while `callbackApiKey` is the `apiKey` used to initialize the scheduled callback service.